A parked car hit by another vehicle counts as a Collision loss under the desk_agent eval's made-up Acme Insurance manual. That classification matters twice: a policy lacking the coverage that responds to the cause of loss gets the verdict DENY, and the deductible taken in step 9.6 must be that coverage's own deductible. The rule sits in step 9.3 of the Desk Settlement Procedure, used by the latency cookbook in Anthropic's claude-cookbooks repository.